**My team wants to know exactly which features are beta before we adopt them. How do the context management options break down on Anthropic-managed Claude in Google Cloud?**

For context and conversation management on Claude Models on Google Cloud (Anthropic managed), the Anthropic-run Claude API reached through a Google Cloud project, mid-conversation system messages are available without a beta label. These features are available in beta:

- Context editing
- Threshold compaction
- On-demand compaction, with the tool runner compaction helper
- Mid-conversation tool changes
- Turn-scoped system messages
- Message threads
- Resumable Messages

Mid-conversation tool changes and turn-scoped system messages belong to the mid-conversation system messages family, yet both are beta. Each feature's page names the supporting models under **Availability**.